"We'll tag it to the client tomorrow," says a developer at a parking-garage support bot company. He wants to connect a garage operator's new bucket tonight and record whose it is once the profile ID turns up in his inbox.

That order doesn't work in Enterprise Frontier Safeguards (EFS) on Claude Platform. The customer's user profile can be set only when the customer-held bucket is connected, and it can't be added afterward. Without the profile, other customers' data can end up in the garage operator's bucket.

He should wait for the ID, then set it while connecting. In the Claude Console, that means selecting **Use this storage destination exclusively for one of your customers** and the operator's user profile. With the Admin API, it means setting `user_profile_id` on `POST /v1/organizations/external_storage`.